**Q: Messy incident: our MCP tunnel's server certificate key was exposed, and the same attacker might have gotten into an Owner's account too. The tunnel is archived. Straight on to revoking tokens?**

**A:** Two things come before that. In a Claude Enterprise MCP tunnel compromise where an Owner's account could also be compromised, first secure that account. Then check each tunnel in the organization, not only the one you archived. Continue with the rest of the response, starting with revoking the archived tunnel's tokens, after that check is complete. The sequence is: archive the tunnel and tell the engineer who runs the stack, secure the Owner's account, check each tunnel, then carry on.